A backend developer at a bookshop is trying out the hosted shopping agent from Anthropic's commerce-agents repository and wants to know which piece will eventually talk to the shop's real catalog.

That piece is `storefront-mcp-server/`, a reference MCP server (a server that exposes tools to the agent) built over a `StorefrontBackend`. It is the part a deployment replaces. To try it, the developer runs:

```bash
python shopping-agent/managed-agents/storefront-mcp-server/storefront_mcp_server.py
```

It serves 127.0.0.1:8200/mcp. That is a local address, and the agent on Managed Agents (beta) calls the server using MCP over HTTPS, so the developer reaches it through an HTTPS tunnel or the business's gateway. Before going to production there is one more step: the identity section of the server's README describes the change that a production deployment makes.